**My report-writing agent needs its search findings right up to the final draft. How do I protect them while other tool output gets cleaned up?**

List the tool under `exclude_tools`. That option belongs to `clear_tool_uses_20250919`, the tool result clearing strategy in Claude API context editing, which is in beta and needs the header `context-management-2025-06-27`. It accepts a list of tool names, and the tools you name are excluded from being cleared while the rest remain eligible. For a tool declared as `{"type": "web_search_20250305", "name": "web_search"}`, the entry is its name, `web_search`. In the Python SDK, pass this to `client.beta.messages.create(...)` together with `betas=["context-management-2025-06-27"]`:

```python
context_management={
    "edits": [
        {
            "type": "clear_tool_uses_20250919",
            "exclude_tools": ["web_search"],
        }
    ]
},
```